**Finding the member behind a Claude Academy enrollment**

The member's user ID and email address are not top-level values on an enrollment. They sit one level down:

```json
"actor": {
  "email_address": "user@example.com",
  "type": "user_actor",
  "user_id": "user_01WxYzAbCdEfGhJkMnPqRsTu"
}
```

Since more types may be introduced, code should look at `type` first and read `user_id` and `email_address` once it sees `"user_actor"`. This nested object is the `actor` field from the Claude API's List Academy Enrollments endpoint, which Claude Enterprise organizations call with a `read:academy` Admin API key. It is closed to Claude Platform (Claude Console) organizations and to organizations with HIPAA readiness enabled.